**Closing the connection one event too early**

A voice assistant for home cooks streams replies from claude-sonnet-5-6 and speaks them as they come. To save time, its client stops reading once the text ends. When a reply is refused, the retry on another model never has a credit to claim.

The client is discarding the event that it needs. With fallback credit on Claude Platform (beta, header `fallback-credit-2026-07-01`), a refusal can return a token that the retry redeems. In a streamed response, `stop_details.fallback_credit_token` and `fallback_has_prefill_claim` both arrive in the final `message_delta` event.

The fix is to keep reading through that final `message_delta`, take both fields from it, and only then build the retry. Both fields can still be `null`, for instance when the request read nothing from the cache and produced no output that another model can continue.